To rename a Managed Agents session from a shell on Claude Platform on AWS, set six variables: the region, session ID, access key ID, secret access key, AWS session token and workspace ID. Then run:

```bash
curl https://aws-external-anthropic.$AWS_REGION.api.aws/v1/sessions/$SESSION_ID \
    -H 'Content-Type: application/json' \
    -H 'anthropic-version: 2026-10-21' \
    -H 'anthropic-beta: managed-agents-2026-04-01' \
    --aws-sigv4 "aws:amz:$AWS_REGION:aws-external-anthropic" \
    --user "$AWS_ACCESS_KEY_ID:$AWS_SECRET_ACCESS_KEY" \
    -H "x-amz-security-token: $AWS_SESSION_TOKEN" \
    -H "anthropic-workspace-id: $ANTHROPIC_AWS_WORKSPACE_ID" \
    -d '{"title": "Order #1234 inquiry"}'
```

The session's title becomes "Order #1234 inquiry". This SigV4-signed request invokes the beta Update Session operation, `POST /v1/sessions/{session_id}`.